In an alert router for a dating app's message-suggestion feature, a developer wrote one rule: any Anthropic audit entry means an employee acted. She wonders whether a machine could ever be behind one.

It can, in a single case. Within Access Transparency, Anthropic's record of human access delivered through the Compliance API Activity Feed, the only event that automated processing can initiate is `cmek_preserve`. That record is written when content is preserved, whether a human reviewer or an automated safety pipeline started the preservation. Her rule holds for `anthropic_access` events, which record human views only, so she should route preservation records separately:

```bash
curl --fail-with-body -sS -G \
  "https://api.anthropic.com/v1/compliance/activities" \
  --data-urlencode "activity_types[]=cmek_preserve" \
  --data-urlencode "limit=50" \
  -H "x-api-key: $ANTHROPIC_COMPLIANCE_ACCESS_KEY" \
  -H "anthropic-version: 2026-10-21"
```